**Q: The agent ran `sed -i` on my config, I called `rewindFiles()`, and the file is still changed. Bug?**

That's expected behavior in the Claude Agent SDK. File checkpointing, the feature behind `rewindFiles()` (`rewind_files()` in Python), backs files up before the Write, Edit or NotebookEdit tools modify them. A rewind therefore doesn't undo what `sed -i` or any other Bash command did to a file. There is one exception: if a tool such as Write or Edit had modified that same file in the main conversation, the rewind covers it. For a file that only Bash touched, `rewindFiles()` leaves the change in place.